**I'm worried a 429 in Claude fast mode locks us out until some long window resets. How long does the SDK sit there?**

The server decides the delay, and it is typically short. When a `speed: "fast"` request exceeds the fast mode rate limit, the Claude API returns a `429` with a `retry-after` header saying when capacity is available. The Anthropic SDK waits for that delay before each automatic retry, and it makes up to two retries by default.

The waits tend to be brief because fast mode rate limits use continuous token replenishment: your token allowance refills steadily. The request succeeds once capacity is available. If even a short pause is unacceptable, set `max_retries` to `0` in Python so the error surfaces at once, keeping in mind that this also disables retries for other transient errors.